A lumber yard's kiosk turns furniture sketches into cut lists with Claude Opus 5.6. While Claude reasons, the screen shows a fake progress bar that crawls to 90 percent on a timer, and customers have stopped trusting it.

Thinking summaries can't fill the wait, because on Claude Opus 5.6 and Claude Sonnet 5.6 a summary arrives only after the reasoning in its block ends. The Claude API has two alternatives:

- **What Claude is working on:** request thinking titles in place of summaries with `display: "titles"`. Each `thinking_delta` event that has text carries one title.
- **How much Claude has thought so far:** stream an estimated token count, which is in beta. The `thinking-token-count-2026-05-13` beta header adds `estimated_tokens` to `thinking_delta` events, and the kiosk adds the values up.

These two models send estimates with any `display` value, so the kiosk can show a title and a count together.